A textile mill has a single deployment, with one certificate authority (CA), connecting Claude to its loom-scheduling server. Its developer wonders whether that deployment must be torn down before the replacement with new certificates can be built.

Here it stays up. In a Claude Enterprise MCP tunnel's certificate option change, the first install is removed early only when all three of these hold:

- The second install needs a CA that the tunnel doesn't have yet.
- The tunnel's second CA is in use by another install.
- No other install shares the first install's CA, with added hosts (extra Docker Compose machines) as the exception.

One failed condition is enough to skip the step. At the mill, no other install uses a second CA, so the developer sets up the second install directly and removes the first only after the setup page's tool call test passes.